Production patterns for SignalWire applications, together with the traps to avoid when building them, are part of what one Claude marketplace plugin says it includes. The claim comes from the plugin's own listing, which mentions both after naming topics such as SWML call flows, REST APIs, and debugging. The plugin making this claim is SignalWire, found at claude.com/marketplace/plugins/signalwire.